The sox-testing skill in Anthropic's Finance & Accounting plugin starts from frequency-based SOX sample sizes and then adjusts for three factors. Risk level is the first: higher-risk controls require larger samples. Prior-year results are the second: a control with prior deficiencies needs a larger sample. Reliance is the third and is worded more loosely, since controls that external auditors rely upon may need larger samples.